Gareth maintains a long-running Claude research agent with two home-made parts: a function that summarizes old history when the conversation grows large, and a counter for total tokens spent on a task. He would like the Messages API to cover both needs.

Two features match, and both are in beta. Server-side compaction has the API summarize the conversation history so that the agent continues from the summary. Task budgets give the whole task a total token amount. The Claude Cookbook agentic search harness of June 25, 2026 turns them on with this Python list:

```python
BETAS = [
    "compact-2026-01-12",
    "task-budgets-2026-03-13",
]
```

`compact-2026-01-12` enables compaction and `task-budgets-2026-03-13` enables task budgets. Gareth needs both identifiers to match that harness, which runs on the `anthropic` Python SDK at version 0.111.0 or later.